Code Review, PR Steward, and Claude Approvals are Claude Code features for the Team and Enterprise plans. Each one requires signing in with a claude.ai account on one of those two plans. They are not reachable with an Anthropic Console API key, and they are not reachable from a third-party provider either.